Scheduling and sales information in GoHighLevel can be reviewed from Claude with a single skill. On the scheduling side it covers calendars and appointments, and on the sales side it covers opportunities and pipelines, in each case within an authorized location. This skill belongs to the MakeBox for GoHighLevel plugin and is called makebox-ghl-calendar-sales.